**`pasted_content` and `builtin` in the TypeScript Claude Agent SDK**

`pasted_content` was added to the `SDKUserMessage` type in version 0.3.277 of the TypeScript Claude Agent SDK. The field holds text that the user pasted rather than typed, and that text is appended after the typed prompt. A second addition in 0.3.277 was `builtin`, an optional field on the `SlashCommand` type, which is set when the command is built into Claude Code.